On a shared Linux build server, an administrator named Tunde launches agents from a supervisor script. He wants the agent's work to run under a dedicated account called `builder` rather than the supervisor's own account.

The Python Agent SDK starts Claude Code as a subprocess, and the `user` option of `ClaudeAgentOptions` names the OS user account that this subprocess runs as. It applies on POSIX platforms and defaults to `None`.

```python
from claude_agent_sdk import ClaudeAgentOptions

options = ClaudeAgentOptions(
    user="builder",
    cwd="/srv/builds/app",
)
```

Changing the account doesn't change everything. Claude Code keeps the parent process's groups and environment, including `HOME`, so Tunde should expect `HOME` to hold the supervisor's value rather than one belonging to `builder`. The process runs in the directory given by `cwd`.